**Q: I figured prompt caching in Claude Code is a setting I need to switch on. Where is it?**

There is nothing to turn on. Claude Code manages the prompt cache, the server's stored state for the repeated start of a request, on every request. You can break it, though, which causes cost spikes. Lydia Hallie's August 14, 2026 article explains that the cache has to match from the very start of the request, and requests always go out in the same order: tool definitions, then the system prompt, then the conversation, with `CLAUDE.md` at its front. If anything in that prefix changes, everything behind it gets prefilled, meaning processed as input, again. A tool result appended to the end of the conversation is the ideal case, since nothing is behind it.